**Q: We bumped up `effort` on Claude Opus 4.6 hoping for better answers, and it takes far longer to get going. Did we break something?**

Probably not. Claude Opus 4.6 does more upfront exploration than previous models, and the tendency is strongest at higher `effort` settings. That early work often helps the final result, so some of the wait is buying you quality. The downside is that the model might gather extensive context or chase multiple research threads without being prompted.

Reread your prompts with that in mind. Any guidance written to make an earlier model more thorough should be tuned for Claude Opus 4.6, which already leans toward exploring before it acts.